# Three tickets, three Claude apps gateway audit events

Audit events are the one-line JSON records that a Claude apps gateway writes to stderr. Each ticket below is answered by a different one.

**Ticket 1: "My script can't call the admin API."** Open `admin.denied`, which lists the method, path, client IP, and a reason. `no_credentials` says the script sent neither `x-api-key` nor `Authorization`. `invalid_key` says its `x-api-key` value matched none of the configured keys. `bearer_rejected` says it sent only `Authorization`, and the value did not verify as a gateway session in `admin.admin_groups`. You cannot compare keys from the log, because the presented key material is left out.

**Ticket 2: "Claude Desktop's bootstrap fetch was rejected for me."** Find `desktop_bootstrap.denied`. It carries the user's identity, so you can search for the person who filed the ticket. One of three reasons accompanies it: `no_policy_matched`, `policy_not_opted_in`, or `not_configured`.

**Ticket 3: "What did this request cost, and why did a filter react to it?"** Token counts and an estimated cost for a request are in `spend.metered`, which is recorded when spend is logged by group through `admin.billing_group_tag`. For the filter question, `guardrail.trace` tells you which filter fired. It does not contain the matched text, so the event alone will not show the wording that set the filter off.